**Briefing: where the Topaz upscale sits in a QuickDesign video pipeline**

*What it is.* `topaz-video-upscale` is a video upscaling model described in the QuickDesign skill of the claude-plugins-community repository. Its entry gives the provider as fal, the category as `video_upscale` and the status as post-pipeline. It lifts generated 720p or 1080p video to 1080p or 4K, bills by the second and offers 60fps as an optional multiplier.

*The placement rule.* Longer videos are built from segments that are concatenated into one file. The skill instructs Claude to upscale only that final file, and only once. Upscaling each segment individually wastes credits and risks visible differences in quality from one segment to the next.

*The sequence.* Segments come from `quickdesign video generate` at native resolution, ffmpeg joins them, and the upscale runs last of the three:

```bash
quickdesign video generate ... -o seg1.mp4
quickdesign video generate ... -o seg2.mp4

ffmpeg -f concat -safe 0 -i concat.txt -c copy final.mp4

quickdesign video upscale ./final.mp4 \
  --provider topaz --resolution 4k -o ./final-4k.mp4 --wait
```

The ffmpeg command only muxes the segments together, so the join costs nothing in quality. The last command selects Topaz as provider and 4K as resolution, and it writes the result to `./final-4k.mp4`.

*What is flexible.* Subtitle post-processing has no fixed position relative to the upscale. The skill treats either order as fine, so subtitles can be handled on `final.mp4` beforehand or on `final-4k.mp4` afterward.